# How to rename a Claude API key with curl

This procedure changes the name of an existing API key by calling the Claude API's Update API Key endpoint from a shell.

**1. Identify the key.** The endpoint needs the key's ID in the URL path. In the example `APIKey` object, the ID begins with `apikey_`, as in `apikey_01BcDeFgHjKmNpQrStUvWxYz`. That ID is a separate field from `partial_key_hint`, which shows the key in a shortened form such as `sk-ant-api03-R2D...igAA`. Store the ID in `API_KEY_ID`.

**2. Choose a name.** The `name` body parameter is an optional string (null is also accepted) whose length must be at least 1 and at most 500.

**3. Send the request.**

```bash
curl https://api.anthropic.com/v1/organizations/api_keys/$API_KEY_ID \
    -H 'Content-Type: application/json' \
    -H 'anthropic-version: 2026-10-21' \
    -H "Authorization: Bearer $ANTHROPIC_API_KEY" \
    -d '{"name": "Staging Key"}'
```

The path is `/v1/organizations/api_keys/{api_key_id}` and the method is `POST`, which curl uses here because `-d` supplies a body. Authentication travels in the `Authorization` header as a Bearer token taken from `ANTHROPIC_API_KEY`. The `anthropic-version` header is an optional string for this endpoint; the reference example sets it to `2026-10-21`, and this command does the same. The reference call differs from this one only in its body, which is the empty object `-d '{}'`.

**4. Check the result.** An HTTP 200 response contains the `APIKey` object. Confirm that its `id` matches `API_KEY_ID` and read its `name` field.